**Decision Guide: Selecting a Statement of Compliance**

During its protocol foundation step, the clinical-trial-protocol skill in Anthropic's anthropics/healthcare repository has Claude write a Statement of Compliance of about 50 lines. It states that the trial will be run in compliance with the protocol, International Conference on Harmonisation Good Clinical Practice (ICH GCP), and applicable state, local and federal regulatory requirements. One of two template statements must be selected, and these questions show what turns on the choice.

**Should the regulations be named?** Statement (1) enumerates the US Code of Federal Regulations (CFR) applicable to clinical studies: 45 CFR Part 46, 21 CFR Part 50, 21 CFR Part 56, 21 CFR Part 312, and/or 21 CFR Part 812. Statement (2) refers only to applicable US CFR.

**Are award terms to be cited?** Statement (2) invokes the Terms and Conditions of Award of a National Institutes of Health (NIH) Institute or Center and leaves the placeholder `<specify NIH Institute or Center (IC) >` to be filled in.

**Whose training is asserted?** According to statement (1), NIH-funded investigators and site staff responsible for conducting, managing or overseeing NIH-funded clinical trials have completed Human Subjects Protection and ICH GCP Training. Statement (2) says this of all personnel involved in conducting the study.

**What stays the same?** The skill's guidance requires each engaged institution to have a current Federal-Wide Assurance (FWA) from the Office for Human Research Protections (OHRP). The institution must also submit the protocol, informed consent documents and recruitment materials to an appropriate OHRP-registered Institutional Review Board (IRB) or Ethics Committee (EC) for review and approval. Both statements require IRB approval for every consent form change and a determination on whether new consent is needed from participants who used a previously approved form.